Getting a production report to appear before the morning meeting takes two parts: a run that can execute with nobody present, and a trigger that launches it. The host environment provides the trigger, and the plugin provides only the run. Because of that split, Claude may describe the report as an overnight one but must not claim to have scheduled it, under the rules of the `morning-plant-pulse` skill in the Claude for Manufacturing plugin.